A parish secretary has to turn a pile of meeting notes into a formal letter on the church's letterhead, with page numbers, in a file her committee can open in Word. The docx skill in Anthropic's anthropics/skills GitHub repository, at `skills/docx/SKILL.md`, covers this kind of job. A skill is a folder of instructions, scripts and resources that Claude loads for a specialized task. This one is for creating, reading, editing and manipulating Word documents (`.docx`) and Word templates (`.dotx`), including tables of contents, headings, page numbers, letterheads, inserting or replacing images, find-and-replace, tracked changes and comments. Had she wanted the notes as a PDF, a spreadsheet or a Google Doc, it would be the wrong choice: the skill's description says not to use it for those, or for general coding tasks unrelated to document generation.